`"code_execution_20260120"` and `"code_execution_20260521"` are both valid entries in a Claude API tool's `allowed_callers` array, the property that restricts who can call the tool. The two are interchangeable. A request that declares either of those code execution tool versions satisfies a tool that lists either caller. The following setting, for example, works in a request whose code execution tool is `code_execution_20260120` just as it does with `code_execution_20260521`:

```json
"allowed_callers": ["code_execution_20260521"]
```